**Scaling agentic coding well versus badly: what's the difference in outcomes, per Anthropic?**

Anthropic's guide on scaling agentic coding across an organization draws the contrast in its foreword. Companies that successfully deploy agentic coding at scale, it says, are changing how their teams work: development cycles get faster, and engineers are freed to concentrate on architecture and innovation rather than repetitive implementation tasks. Organizations that approach the transformation haphazardly often run into three problems, in Anthropic's account: resistance to adoption, inconsistent results, and missed opportunities to fundamentally reimagine how software gets built. The guide, which centers on Claude Code, says these troubles come "often," not in every case.